**Architecture review handout: adding dreams to a Managed Agents system**

This handout answers the standing review questions for dreams, the Claude Managed Agents feature in which Claude consolidates an agent's memory store using earlier session transcripts.

**Platform and maturity.** Dreams belong to the Managed Agents API on the Claude API and are in research preview.

**Model dependency.** Only select models can run a dream. In the Fable family they are Claude Fable 5.2, 5.1 and 5. Opus contributes five: Claude Opus 5.6, 5.5, 5, 4.8 and 4.7. Sonnet contributes four: Claude Sonnet 5.6, 5.5, 5 and 4.6. Claude Haiku 5.5 is the single Haiku entry.

**Beta dependencies.** A system that creates dreams, inspects their output and starts sessions with it relies on three beta headers, split by the kind of call:

- Dream endpoints take `dreaming-2026-04-21`.
- Memory store calls take `agent-memory-2026-07-22`.
- Session calls take `managed-agents-2026-04-01`.

**Zero data retention (ZDR).** Dreams are not eligible. Where ZDR is a requirement, the feature is ruled out, with one carve-out: self-hosted Managed Agents under Legacy ZDR.

**HIPAA.** Dreams are not eligible. The status covers all Managed Agents sub-features, so switching from dreams to a different Managed Agents capability does not change it. The Legacy ZDR carve-out is stated for ZDR only.

**Endpoints covered by the data handling status.** These are `/v1/agents`, `/v1/sessions` and `/v1/environments`.

**Reversibility.** A dream writes to a new output store and leaves the input store as it was, so an unsatisfactory result can be deleted or archived through the Memory Stores API.